**Q: Fresh MCP Inspector server entry, nothing changed. What does it send on connect?**

It sends a plain `initialize` request. The MCP Inspector gives each server a protocol era setting, and the default is `legacy`, meaning MCP as it was before the 2026-07-28 revision. In that mode the Inspector does no probing at all, so it never tries `server/discover` to check whether your server supports the newer revision. A server that you want to inspect as a 2026-07-28 server needs its `protocolEra` changed to `auto` or `modern`, which the web client offers under **Server Settings**.